Lena inherited a dotfiles repository from a former colleague. One line in it tells Claude Code which small model to use for behind-the-scenes work, and she wants to know whether to keep it:

```bash
export ANTHROPIC_SMALL_FAST_MODEL="<haiku-class-model-id>"
```

That variable names the Haiku-class model for background tasks, but it is deprecated. The variable to set in Claude Code is `ANTHROPIC_DEFAULT_HAIKU_MODEL`, because Claude Code uses the model in it for background functionality. Lena replaces the old line in her `~/.zshrc` with this one:

```bash
export ANTHROPIC_DEFAULT_HAIKU_MODEL="<haiku-model-id>"
```

The newer variable does two jobs. Besides selecting the model for background functionality, it sets the model ID that the `haiku` alias resolves to. Whatever Lena puts there is therefore also what she gets when she chooses `haiku`.